**Q: We go over the usual approver's head if the target is a customer of ours. I believe ip-legal has a place for that kind of override?**

It does. The cold-start interview in the ip-legal plugin (GitHub repository anthropics/claude-for-legal) asks what triggers an automatic escalation regardless of the default approver. Your case is the first of four triggers it lists as common: the counterparty is a current customer or partner, the counterparty is larger or better-resourced, the assertion involves a patent, or the matter is likely to attract press. These are offered as common examples within an open question, and it follows directly after the question about who signs off on each action.